**The last, permanent step of CMEK setup on Claude Platform**

A verified customer-managed encryption key (CMEK) still has to be tied to a workspace, and that link cannot be reversed. In the Claude Console's Data retention page:

1. Use the dropdown at the top to choose the workspace.
2. Find **Encryption key**, select your key, and click **Save**.
3. Confirm by checkbox that you've read the CMEK documentation, then click **Confirm**.

You know the change went through when the page displays **Workspace settings updated.**